**Q: Our team's shared drive has an incoming folder with thousands of unsorted files. Is a "go organize this for me" job something the Claude API can handle?**

Yes, this is the kind of task that suits managed agents on Claude Platform, which are agent loops that run on Anthropic's infrastructure instead of your server. They fit long-running, file-touching production work.

In a file share cleanup, the managed agent reads a spec of the target directory structure, walks the messy incoming folder, and moves files into the right project folders. It archives duplicates and zero-byte files, and it flags anything it can't confidently place. A session, meaning one run of the agent, can go for minutes against thousands of files, while your app streams its events into a live activity feed.